Of the two history rewrites in a beekeeping advisor on Claude Sonnet 5.5, one was easy to remove: a system prompt re-rendered on each request. The other, client-side compaction that keeps only the latest turns, has no natural append-only form (one that leaves sent content untouched) without the `compact-2026-09-04` beta, which the team has not adopted. Both invalidate later thinking blocks under the Claude API's preserved-thinking check.

They land in different parts of the preserved-thinking migration report. The prompt fix is a numbered diff under "Changes". The compaction goes under "Causes measured and decided", recording what was measured, what keeping it costs and which setting was chosen. The choice is between `"error"` and `"drop_block"`, and production must never use `"error"` while a measured but unfixed cause remains, so this entry records `"drop_block"`.